Users of an AI email client wanted incoming mail to update HubSpot, edit Notion or post to Slack on its own, with no chat window involved. The client was Shortwave, whose team had started it in 2022. Working on that request, the developers saw that inbox events were only one possible trigger alongside webhooks, schedules, RSS feeds and form submissions, and that an unattended cloud agent could exist outside email altogether. That realization led them to build Tasklet, a general-purpose agent product.